`pr_review/` is a fixture in the Claude Managed Agents example data of Anthropic's claude-cookbooks repository, used for finding, proving and fixing a pull request's bugs in about 10 minutes. It holds `tinyshop/`, a small shop service with its tests; `patches/postage_quote.patch`, a pull request that adds a shipping quote button to the order page and brings a bug its own tests miss; and three prompts, `prompts/find.md`, `prove.md` and `patch.md`. Both `CMA_review_pull_requests.ipynb` and `claude_agent_sdk/pr_review_crew/pr_review_crew.ipynb` read it, so they follow the same pull request.